**Zoom Contact Center: `entryId` or `apiKey`? Which goes with what?**

It depends on the use case. The Contact Center Web preflight runbook, part of the partner-built Zoom plugin in Anthropic's knowledge-work-plugins repository, assigns `entryId` to chat, video and ZVA entry points. It assigns `apiKey` to scheduled callback and campaign/tag use cases. A chat entry point therefore needs an `entryId`, while a scheduled callback needs an `apiKey`. One condition adds a further check: if the integration needs in-client app behavior, the runbook says to verify the Zoom App credentials and the required scopes as well.